`morning-plant-pulse` is the only scheduled chain in the Claude for Manufacturing plugin, and it is also the only chain with no approval gate. The skill treats these two facts as one: it reads data, produces a page and writes to no system of record. Its dashboard lives in the user's own Claude artifact store, which is not a system of record either. The skill gives this as the reason it is safe to run unattended, and as the reason no other chain in the build should ever be scheduled.